**Seeing cache and model usage in Claude Code**

A Pro user who returns to a Claude Code session once its prompt cache has lapsed is told, in a footer hint, approximately how many uncached tokens the coming turn will send. That hint arrived in release 2.1.92. Subscription users wanting usage split by model and by cache hits got it in the same version through the `/cost` command. Choosing a version's notes also became interactive in 2.1.92, with a picker behind `/release-notes`.